A smart-lock company has Claude run a firmware utility that trusts only one specific server certificate. The utility began rejecting its connection after a teammate forbade just the `DELETE` method on that server.

The cause is decryption. In Claude Tag (API in beta, Claude Enterprise organizations only), Agent Proxy decrypts requests to a host in two cases: when an allow entry names the host, and when a block entry covers only some of its methods or paths, in which case requests to the rest of the host are decrypted. Decryption breaks certificate pinning, which is what the utility does, and it also breaks client certificates.

The utility's own requests were never blocked, yet they became subject to decryption. Swapping the partial block for an allow entry wouldn't help, because Agent Proxy decrypts requests to an allow entry's hosts as well.